**Q: When I log a development with `matter-update` in the litigation-legal plugin, it rewrites the matter's `matter.md`, right?**

No. In the litigation-legal plugin of anthropics/claude-for-legal, the `matter-update` skill loads `matter.md` as a reference only and tells Claude not to rewrite it. The skill loads context from four files under `~/.claude/plugins/config/claude-for-legal/litigation-legal/`, each with its own job:

- `matters/_log.yaml`, where Claude finds the matter's row
- `matters/[slug]/history.md`, the file that receives the appended entry
- `matters/[slug]/matter.md`, read for reference and left unchanged
- `CLAUDE.md`, consulted for risk calibration if risk is being re-assessed

Here `[slug]` stands for the matter's identifier. The new event belongs in `history.md`, and field changes belong in the log row.